Suppose a secret already lives in AWS Secrets Manager, Google Cloud Secret Manager, an environment variable or a file, and Claude Tag sessions in your self-hosted environment need it for a connected service. The self-hosted Agent Proxy can fetch that value on its own. You describe the location and the hosts allowed to receive the secret in an entry, then put the entry's id in the credential. Those entries make up the proxy's secrets file.